Page cursors in the Claude Skills API, which manages Agent Skills, are tied to the response shape that issued them, so a cursor from one shape is invalid on the other. Without the `skills-2025-10-02` beta header, a list comes back as `{ data, next_page }` with no `has_more`, `limit` takes values from 1 to 1,000 with a default of 20, and versions are sorted newest first. With the header, a list comes back as `{ data, has_more, next_page }` and versions are sorted oldest first.